Priya, a Python developer, asks Claude for five tagged stories in one call, and her parser fails on the last one. She should check `stop_reason`, the Claude API response field that says why generation ended.

Anthropic's Claude Cookbook notebook "Sampling responses from Claude beyond the max tokens limit" (published May 8, 2024) showed this symptom. With the legacy model `claude-haiku-4-5` and `max_tokens=4096`, it requested five stories of at least 1000 words each in `<story_1>`, `<story_2>`, ... tags. Four came back complete, and `<story_5>` stopped mid-sentence, unclosed.

```python
# message is the result of client.messages.create(...)
print(message.stop_reason)  # max_tokens
```

The value `max_tokens` means the output limit cut the text off. Claude Opus 5.5, Sonnet 5.5, Fable 5.1 and Haiku 5.5 accept up to 128K output tokens, so Priya can raise the limit there. If text still truncates, she sends a new user turn: "Continue exactly where you left off."